Workspace or organization: which one receives your own encryption key? Claude Platform customers attach the key to a workspace, whereas Claude Enterprise customers add it to the organization. Either way, protection covers data written after the key takes effect, and there is no undo, because the key stays and can't be swapped out. The feature that works this way is customer-managed encryption keys (CMEK), under which the key remains in your key management service.